A plant controller wants to jot a commercial rate into the general setup file so it sits next to everything else about the plant. Claude for Manufacturing does not permit that. The setup file, which holds the `## Plant context` block, never holds a rate value, and `plant_setup.py render`, the command that rebuilds each page's readable view, refuses one. The setup file does have `### Commercial rates` lines, but each line carries only that rate's state. Rates belong to the separate `## Plant rates` block at `rates_path`, which skills that price read. Even there, the readable view on the private `Plant rates: <company>` page shows each rate's state and never the number. The controller who opens either readable view will see states rather than amounts.